**What should I look for when testing a Skill on each Claude model?**

*We'll run one Agent Skill on Haiku, Sonnet and Opus. I know I should test all three, but what am I checking in each run?*

Each model family comes with its own question:

- **Claude Haiku** (fast, economical): does the Skill provide enough guidance?
- **Claude Sonnet** (balanced): is the Skill clear and efficient?
- **Claude Opus** (powerful reasoning): does the Skill avoid over-explaining?

The Haiku and Opus checks pull in opposite directions, since one looks for too little detail and the other for too much. Skills are additions to a model and their effectiveness depends on it, so for shared use, revise toward instructions that work well on all three.